A contractor setting up the Claude desktop app for a media agency receives three values from the client: a workspace region, a workspace ID and an AWS API key. Seeing "AWS", he looks among the Bedrock settings and finds nothing named after a workspace.

Claude Desktop on 3P (third-party) has another family of managed-configuration keys for these values, prefixed `inferenceAnthropicAws` and separate from the `inferenceBedrock*` keys:

- `inferenceAnthropicAwsRegion`, named "Workspace region" in the app
- `inferenceAnthropicAwsWorkspaceId`, named "Workspace ID"
- `inferenceAnthropicAwsApiKey`, named "AWS API key"

"Workspace region" should not be confused with "AWS region", which is `inferenceBedrockRegion`, and "AWS API key" is not "AWS bearer token", which is `inferenceBedrockBearerToken`. All three are Connection keys. The region and workspace ID keys also work with the Admin Console, while the API key has no Admin Console badge.